After a morning on a trademark fight, Keiko needs to turn to a different client's contract dispute and wants to be sure she has landed on the right file.

She uses the litigation-legal plugin in Anthropic's claude-for-legal repository and runs `/litigation-legal:matter-workspace switch <slug>`, giving the matter's short name. The `matter-workspace` skill lays out three steps for Claude. First, confirm that `matters/<slug>/matter.md` exists, and if it does not, offer `/litigation-legal:matter-workspace new <slug>`. Second, edit one line in the practice-level CLAUDE.md, the plugin's practice profile:

```
Active matter: <slug>
```

That line is the single source of truth for which matter is active. Third, show her the `matter.md` summary so she can confirm she is on the right matter before continuing.